Kwame, a front-end engineer at a freight-booking company, opens a prototype and sees that the buttons resemble the ones in the app without being the same. He suspects the finished feature will look different from what stakeholders approved.

The difference comes from what Claude Design had to work with. Without a product's components, Claude draws its own version that only looks similar. With the real components, meaning the same buttons and forms the product already uses, the prototype matches what engineers will build.

Kwame's team has two ways to get a prototype that matches the product. The recommended one is to set up a design system, which keeps colors, type and components in one place in Claude. The other is to ask for the design from a Claude Code session inside the project's repository, where Claude can read the code.